Create once, reference by ID: that is the intended life cycle of an agent in Claude Managed Agents. An agent persists after creation, so code that serves incoming requests has nothing to create again. It reads the stored agent ID and starts a session with `sessions.New`. A Go handler that builds a fresh agent for each request has made a mistake, and the call to move out of it is `agents.New`, which the Anthropic Go SDK exposes as `client.Beta.Agents.New`.